A file uploaded through the Files API in one part of your Claude Platform organization may be out of reach for a request running elsewhere in it. The same holds for a Message Batch created via the Batch API and for a Skill created via the Skills API. On the Claude API and some cloud platforms, prompt caches are isolated along the same line. The boundary in all these cases is the workspace, and a request runs in just one.